**Q: Any automated way to get a second opinion on a plugin skill?**

Yes. The skill-development skill in Anthropic's plugin-dev plugin for Claude Code recommends the skill-reviewer agent as part of validating a skill. The suggested request is:

```
Ask: "Review my skill and check if it follows best practices"
```

The skill-reviewer agent checks three things: description quality, content organization, and progressive disclosure. Progressive disclosure means keeping SKILL.md, the skill's main file, lean while detailed content sits in the references/ directory and is loaded as needed. The recommendation appears in Step 5 (Validate and Test) of the skill creation process, alongside a list of eight validation checks.